Three members of a birdwatching club offer to fund a sighting-log summarizer from their own Claude subscriptions. One has Pro, one has Max, and one has Ultra. Nobody is sure whose plan can pay for API requests, or for how many.

Monthly Claude API credits depend on the plan:

| Plan | Monthly API credit |
| --- | --- |
| Max | $100 USD |
| Ultra | $200 USD |
| Team, including the discounted Nonprofit and Scientists plans | Pooled, at most $500 USD |
| Free, Pro, Enterprise | Not eligible |

The Pro member has nothing to claim, and the Ultra member brings the largest amount. Because a Claude Console organization can receive credits from only one plan, the club can't combine Max and Ultra credits in the same organization. The Ultra subscriber links the organization where the summarizer will be built.